**Q: New admin here. Someone mentioned usage tags for Claude Desktop. When did they show up and what does the config look like?**

Usage tags shipped as the beta MDM (device management) key `usageTags` in Claude Desktop v18.57950.1 (2026-12-08); 18.57950.0, which some computers got first, is covered too. Its type is `object[]`, a list of objects. Each object has a `name` string, a `values` list of strings, and a `required` boolean. In local-file or Bootstrap JSON, the list sits under `otlp`:

```json
{
  "otlp": {
    "usageTags": [
      {
        "name": "<string>",
        "values": ["<string>"],
        "required": "<boolean>"
      }
    ]
  }
}
```

The key was still beta in v20.24353.0 (2027-01-05), which raised the limit from 16 tags to 64. With more than 16, older versions offer no tags and can block WSL sessions.